"Why is there a secret in this profile?"

While reviewing a colleague's change, a systems engineer named Priya spots an OAuth client secret inside the configuration profile bound for every employee's computer. Her instinct is to reject it and build a script that fetches the value separately.

The profile configures in-app Google sign-in for Claude Desktop on 3P with Google Cloud's Agent Platform (formerly Vertex AI), and the secret belongs to the **Desktop app** OAuth client that the organization created in its own Google Cloud project. That secret is safe to distribute in a managed configuration profile.

For installed applications, Google does not treat the client secret as confidential. The flow is protected by PKCE and by the loopback redirect, which returns the sign-in to `http://127.0.0.1:<port>` on the user's machine. Priya can approve the profile with the client ID and secret included and skip the script.